The `/sandbox` command in Claude Code configures the built-in sandboxed Bash tool. Setting that tool to auto-allow mode is the starting point for reducing permission prompts on your own machine outside auto mode, the permission mode in which a classifier reviews actions. On its own the tool constrains only shell commands, so it is not sufficient for fully unattended runs with `--dangerously-skip-permissions` or auto mode. It does not support native Windows.

```
/sandbox
```